**Worked example: a digest with one quiet channel and one missing name**

This example follows the instructions in the channel-digest command of the partner-built Slack plugin, found in the GitHub repository anthropics/knowledge-work-plugins. The channel names are illustrative.

Suppose a user supplies this text, which reaches the command as `$ARGUMENTS`, its comma-separated list of channels:

```
#design, launch-plans , #old-project, #desing-review
```

Parsing comes first. The command tells Claude to split the list at the commas and remove the leading `#` and the whitespace from each piece, which yields four names: `design`, `launch-plans`, `old-project` and `desing-review`.

Now assume that `design` and `launch-plans` are active, `old-project` has had no recent messages, and `desing-review` is a misspelling that matches no channel. For `old-project`, the instruction is to say that the channel has been quiet and to mention when its last message was posted, provided that this is visible. For `desing-review`, Claude is told to let the user know that the name could not be found and to continue with the remaining channels, so the typo does not stop the digest.

The results go into the command's template, which opens with a dated heading and gives each channel its own heading with bullet points underneath:

```
*Channel Digest — <today's date>*

*#channel-1*
- Summary point 1
- Summary point 2

*#channel-2*
- Summary point 1
- Summary point 2

...
```

Here `*#design*` and `*#launch-plans*` would take the place of the sample headings. The `#` removed during parsing reappears in each channel heading of the output.